**New to Claude Platform. What are the actual steps for tying requests to one of my customers?**

**Answer:** There are two steps, and the first happens only once for each end customer, meaning each person or company that uses Claude through your product.

1. Create a user profile for the customer by calling `POST /v1/user_profiles`. The response returns the profile along with its ID, which has the `uprof_` prefix.
2. Send that ID on every request you make for that customer.

Anthropic assigns the ID, and it is opaque. If you supplied a name or metadata when creating the profile, none of those details are held in the ID itself. A returning customer keeps the same profile, so reuse the ID rather than creating another.